Two minutes for a quick start, or 10-15 minutes for the full version, is the time that Anthropic's QUICKSTART.md gives for setting up a Claude for Legal plugin. Setup comes ahead of every other command, and a user who skips it will see the message "Run setup first". The remedy is the setup interview, invoked as `/<plugin>:cold-start-interview` with the plugin's name filled in, for instance `/privacy-legal:cold-start-interview`.